A trade journalist is writing about large investors that are early in putting AI to work on how their organizations run, and she needs an example with a clear attribution. Norges Bank Investment Management (NBIM), which manages the world's largest sovereign wealth fund, is one she can cite. Anthropic's webinar page on NBIM describes it as "pioneering the use of Agentic AI to transform their operations." The word "pioneering" is Anthropic's characterization, so her article should attribute it to Anthropic. For NBIM's own account she can watch the on-demand webinar that the page presents, where NBIM speakers describe deploying AI and measuring its impact, joined by speakers from Anthropic and AWS.